**Q: We access Claude through Claude Platform on AWS. If we use the Python SDK worker, can our self-hosted Managed Agents sessions have memory stores?**

No. Memory stores for self-hosted sandbox sessions in Claude Managed Agents aren't available on Claude Platform on AWS, and the same holds for Claude Models on Google Cloud (Anthropic managed).

Two separate conditions apply to this feature, in which the worker downloads and syncs a working copy of each store. One concerns the worker, which must come from the Python, TypeScript or Go SDK. The other concerns the platform. Your Python worker meets the first condition, but choosing a supported SDK doesn't lift the restriction on those two platforms.